**Connecting an event to an Enterprise Admin API key**

An organization that runs several automations against the Claude Tag API (beta, Claude Enterprise organizations only), each with a separate Enterprise Admin API key, can tell their changes apart in the Activity Feed. Every event that came from the API names the key through its `apikey_` ID. That ID sits on the event's actor, which for these events is an `api_actor`.